Document blocks, such as PDFs, are added to the image tally on two platforms that serve Claude: Amazon Bedrock and Claude Models on Google Cloud (Google managed). There, `image` blocks and document blocks count together toward the threshold of 20. A request that goes above it puts each of its images under a stricter per-image dimension limit than the usual 8000x8000 px, and images exceeding that limit are rejected with an `invalid_request_error`.